A home-brewing advisor works through recipe problems on Claude Fable 5.2, and its router hands the chat to Claude Opus 5 as a backup. The developer plans to write a filter that strips the newer model's reasoning out first, fearing an error or a charge for unusable tokens.

No filter is required. Claude Opus 5 can't read Claude Fable 5.2's `thinking` blocks, so the API drops them before the model receives them. The request succeeds, and the dropped blocks aren't billed. The consequence to plan for is that turns after the switch run without the reasoning Claude Fable 5.2 had built up about the recipe.

The opposite direction keeps everything. Claude Fable 5.2 reads Claude Opus 5's blocks, so a conversation that moves from `claude-opus-5` onto `claude-fable-5-2` retains its earlier reasoning.